**How to set up Claude Cowork for an interview debrief**

These steps prepare Claude Cowork to turn interviewer scorecards into a debrief brief, the summary that a hiring panel reads before it meets.

1. **Add the Human Resources plugin if you can.** The plugin supports people operations, including recruiting, onboarding, performance reviews, compensation analysis and policy guidance. This step is optional. If your admin manages plugins and this one isn't available yet, skip it, because the debrief prompt works without the plugin.

2. **Connect your tools.** Go to Customize → Connectors in Cowork. Connectors let Cowork work directly with your systems, and you control permissions and access.

3. **Gather the files into one folder on your machine.** You need the scorecard export or pasted feedback, the competency rubric for the role, and the interview plan. For a Senior PM Growth opening, the folder could look like this:

```
Hiring / Senior-PM-Growth / debrief
  scorecards-export-ARivera.csv
  competency-rubric.pdf
  interview-plan.docx
```

4. **Point Cowork at the folder.** It becomes the working folder. Cowork reads its inputs from there and writes the finished brief back to the same place.

5. **Create a project if debriefs are a weekly task.** A Cowork project made from the role folder keeps the rubric and instructions attached.

With the folder selected, ask Cowork to synthesize the scorecards into the brief, and include the instruction "Do not recommend hire or no-hire; that decision belongs to the panel."